**My cancel request on a batch came back 400. How do I tell what went wrong?**

Look at `error.details.error_code` in the response body. The Claude API's beta Cancel a Message Batch endpoint (`POST /v1/messages/batches/{message_batch_id}/cancel`) has two error codes of its own that can appear there:

- `claude_code_key_creator_not_member`, with HTTP status 400
- `organization_on_hold`, with HTTP status 400

Since both share the same status, the 400 alone won't distinguish them; branch on the `error_code` value instead. These two are not the only possible failures. Like every Claude API method, the cancel call can also return the general HTTP errors, so keep a fallback path for responses that match neither code.